A team moves its writing assistant from the Messages API to Claude Managed Agents and keeps the old code that assembled streamed text. The code waits for `content_block_delta`, and on the new stream it never matches anything, so the editor shows no text in progress.

Incremental text in Managed Agents comes from live previews, enabled with the `event_deltas[]` query parameter on a stream connection. Their wire format is not Messages API streaming. The delta type is `content_delta`, and it sits inside an `event_delta` event:

```json
{"type": "event_delta", "event_id": "sevt_01abc...", "delta": {"type": "content_delta", "index": 0, "content": {"type": "text", "text": "Here is the summary"}}}
```

An accumulator written for the Messages API does not carry over unchanged. The team needs to rewrite it to read `delta.content.text` and collect the text by `event_id` and `delta.index`, or use the accumulator helper in the Python, TypeScript or Go SDK.